**Decision guide: the recipient and the demand in an ip-legal cease-and-desist letter**

Steps 3 and 4 of send mode in the cease-desist skill (ip-legal plugin, Anthropic's claude-for-legal repository) settle two questions before a cease-and-desist letter (C&D) is drafted.

**Who is the recipient to us?** The answer changes the tone, the approver, and whether to draft at all without escalation.

| Recipient | Handling |
|---|---|
| Competitor, direct or adjacent | Standard posture |
| Reseller or channel partner | Tone adjusts; consider the soft-letter path |
| Former licensee, ex-employee or former partner | Contract provisions likely apply; cite them |
| Stranger or random infringer | Standard |
| Current customer or partner | Automatic escalation per the practice profile; flag before drafting |

The rules behind this table come from the practice profile at `~/.claude/plugins/config/claude-for-legal/ip-legal/CLAUDE.md`. Its `## Enforcement posture` part holds the posture, C&D triggers, soft-letter criteria, approval matrix and automatic escalations. The skill also reads `## IP practice profile` for the practice area mix, registered jurisdictions and outside counsel roster, `## Outputs` for the work-product header and role, and `## Who's using this` for lawyer or non-lawyer status.

**What does the client actually want?** Choose from these remedies:

- **Stop** the infringing use.
- **Account** for sales, profits and volumes, as a damages baseline.
- **Destroy** or recall infringing inventory.
- **Damages**, meaning a monetary settlement.
- **Transfer or assign** the domain, the account, or the accused mark or copyright.
- **Public correction**, through takedown of offending content or a public statement.
- **Confirm in writing**, with a compliance undertaking by a date.

Only the remedies really sought should be picked. The skill requires a demand proportionate to the harm, reasoning that an overbroad demand is evidence of bad faith if the matter is ever litigated.